# Postmortem: the restart button that left a workflow run stalled

**System.** An internal console drives Claude Managed Agents sessions (beta, header `managed-agents-2026-04-01`). Each session is created with a budget, a hard cap on spend measured at public list rates.

**What happened.** A session with an open workflow run reached its cap, and all of its threads paused. An operator typed a follow-up, which the console sent as `user.message`. The API returned a 400 error that named the only events a session at or over its budget accepts: `user.tool_confirmation`, `user.tool_result`, `user.custom_tool_result` and `user.interrupt`. The operator then pressed Restart, which sent `user.interrupt`. The request was accepted, yet nothing showed in the event list. After a colleague raised the cap, the threads continued, but the workflow run stayed paused.

**Causes.**

1. The console let an event that starts new work go to a capped session, where such events are rejected.
2. Restart relied on an interrupt. With every thread already paused at the cap, an interrupt stops no thread and is omitted from the event list, but it can still pause open workflow runs, as it can at any other time.
3. The team assumed that a budget update resumes everything. An accepted update, whether it changes or removes the cap, automatically resumes only what the budget paused. Those runs receive `workflow_run.status_running`. A run paused by an interrupt receives no such event.

**Recovery.** With the cap already raised, the operator sent a `user.message` asking the agent to continue its runs.

**Changes.** When the session-level `stop_reason` is `budget_reached`, the console now offers a budget update in place of Restart. If an interrupt was sent anyway, it updates the budget first and sends the continue message second.